Before a weekend sale, a furniture retailer's developer has just pointed Claude's traces at the company's monitoring tool and wants proof that real traffic gets through.

The check for an OpenTelemetry destination, the OTLP endpoint setting that receives Claude API spans, has three steps.

1. Generate activity in a workspace that the destination covers. Send a Messages API request from the Console's playground or from the application, or start a Managed Agents session.
2. On the Console's OpenTelemetry settings page, confirm that the **Delivery** column shows **Healthy** for the destination. This can take about a minute.
3. In the observability platform, filter on `service.name` = `claude-platform` to find the request's spans.

The workspace matters, because spans go to enabled destinations covering the workspace where the request or session runs. If the **Delivery** column shows **Failing**, the developer can hover over it to read the last error.